**I'm new to Metal. If my firm keeps lists and activity records there, what can Claude use to reach them?**

Metal's listing in the Claude marketplace provides five tools for this, three for lists and two for activities. The list tools are `list_lists`, `get_list` and `get_list_entries`. The activity tools are `get_activities` and `get_activity`.

Pay attention to the names, since they are easy to mix up. `list_lists` repeats the word because its verb and its object are both "list." The plural activity tool is `get_activities`, which starts with "get" even though other plural tools in the Metal listing, such as `list_teams` and `list_workflows`, start with "list." Lists and activities are two of the record types that Metal lets users search from Claude.